**Worked example: following margins and guidance through an earnings update**

Suppose an analyst asks the equity-research earnings command from Anthropic's anthropics/financial-services repository to cover a company's latest quarter and cares most about margins and guidance. The command's instructions show how those two topics would travel from raw documents to the finished report.

The material comes first. Claude is directed to search for the latest earnings press release, the 10-Q filing on SEC EDGAR, the transcript of the earnings call, the investor presentation or supplemental materials, and Bloomberg/FactSet consensus estimates.

Next, the key metrics analysis takes up both topics. It traces margin trends at three levels: gross, operating and net. It classifies guidance as raised, maintained or lowered, and it updates forward estimates. The same analysis splits revenue by segment and by geography.

Charts follow. The command asks for 8-12 of them, and two types bear directly on the analyst's interest: margin trends and estimate revisions. The remaining types are quarterly revenue progression, quarterly EPS (earnings per share) progression, revenue by segment, a beat/miss summary and valuation charts.

Last, the pre-delivery quality checklist tests the result. The margin chart, like every figure and table, must carry a source citation, and it must be embedded along with all the other charts. Any guidance change has to be clearly documented. The checklist further requires data from the latest quarter rather than stale figures, beats and misses stated as specific numbers, clickable hyperlinks in the sources section, and a rating and price target given upfront.